A sales operations analyst belongs to more than one organization in InfiniteWatch and wants to know which one's customer conversations will come back when he asks questions through Claude.

The answer lies in how the InfiniteWatch MCP connector handles access. It uses InfiniteWatch authentication and organization selection, so he signs in through InfiniteWatch and selects an organization. Each connection and each tool call, meaning each request the connector makes to one of its tools, is scoped to the organization he selected.

As a result, he can access only the data available to him within that organization. Data from another organization is outside the scope of that connection, and so is any data in the selected organization that his account can't access.